**Decision Guide: Which Part of Claude's Legal Plugin Fits the Request?**

In-house legal teams using the Legal plugin from the Claude marketplace can match an incoming request to a command or skill by asking what has arrived.

**Has an NDA (non-disclosure agreement) come in?** Run `/triage-nda`. This rapid pre-screen places the NDA in one of three categories: standard approval, counsel review or full review.

**Is someone asking where an agreement with a vendor stands?** The command for vendor agreement status is `/vendor-check`.

**Is the request a common inquiry with a standard reply?** `/respond` creates templated responses for inquiries such as data subject requests and discovery holds. The `legal-response` skill draws on configured templates and includes built-in escalation checks for situations in which a templated reply shouldn't be used.

**Is the business proposing something new?** For a proposed action, product feature or business initiative, use the `compliance-check` skill. It surfaces the applicable regulations, the required approvals and the risk areas.

**Does a lawyer need context on the day, a subject or an event?** `/brief` generates contextual briefings in three kinds: a daily brief, topic research or incident response. The daily kind suits the start of the working day, when a lawyer wants a scan of legal-relevant items across places such as email and calendar.

After any of these paths, the output should go to a licensed attorney for review, as the plugin's listing states.